Claude Managed Agents gave ABC Legal, a U.S.-based legal document delivery company, four things: one common deployment structure, shared workspaces, a single audit and billing surface, and always-on agents running in the cloud instead of on a person's laptop. CTO Brandon Fuller deployed it because the company's early agents had been scheduled tasks on individual desktops, living wherever their builder had put them. Moving them off personal machines would let them run unattended and show Fuller what existed, what it cost and whether it had run.